Instant Website by WeInc, a Claude marketplace plugin, supports users who want their own web address for a site. Claude can check whether a domain name is free, using the `check_domain` tool, or connect a domain the user already owns, using `connect_domain`. Having one's own domain is part of a paid WeInc plan.